`claude_code_self_hosted_runner_last_poll_age_seconds` reports the seconds since a Claude Code self-hosted runner's last successful poll; alert when it is over 60. The runner executes cloud sessions on your hosts (public beta on Team and Enterprise plans). Its companion, `claude_code_self_hosted_runner_poll_errors_total{error_kind}`, is a cumulative count of PollWork failures by kind: `transport`, `timeout`, `5xx`, `429` or `4xx`. All five series exist from process start.

```
claude_code_self_hosted_runner_last_poll_age_seconds > 60
rate(claude_code_self_hosted_runner_poll_errors_total[5m]) > 0
```